The lawyer for a regional brewery is reviewing a plan to engage a brand photographer and knows only that "we'll pay her something per shoot." He wants to know which money facts to collect. The economics part of the intake in the worker-classification skill, part of Anthropic's employment-legal plugin, lists five questions Claude asks about a proposed engagement.

How will the worker be paid: hourly, daily or a fixed project fee? Will the company provide equipment, tools or software, or does the worker use their own? Do they work for other companies, or will the engagement be exclusive? Will they bear any financial risk, meaning they can profit beyond the fee or lose money on the engagement? Do they have their own business entity, such as an LLC, S-corp or sole proprietorship? Anything the lawyer cannot answer is noted as a gap that affects the analysis.